**A `${ROOMS_API_KEY}` reference in the `env` field**

`${ROOMS_API_KEY}` is a variable reference: it names an environment variable without holding its value. Claude Code accepts this form in `.mcp.json`, the file that stores project-scope MCP servers and is shared with everyone who clones the repository. After adding the server at project scope, open `.mcp.json` and fill in the empty `env` field of the server's entry. For a room booking server that reads its API key from `ROOMS_API_KEY`, the line is:

```json
"env": { "ROOMS_API_KEY": "${ROOMS_API_KEY}" }
```

The committed file then contains only the variable's name.